The Claude Security plugin for Claude Code scans a large repository with attention on the code an attacker can reach. Tests, fixtures and generated code are treated as background rather than targets, although a dedicated secrets pass still checks fixtures for real committed keys. Unless the user points it there, a codebase scan is told to ignore vendored and installed third-party code such as `node_modules` or a virtual environment: it reads there only to understand the user's own code and reports no finding there. A scan of changes does still review a change to such code.